**Anthropic Java SDK 1.3.0**

Anthropic Java SDK 1.3.0, dated 2025-04-30, included two client features. It added support for setting the base URL via an environment variable, and it made pagination robust to missing data. Base URL handling was extended later, when version 2.2.0 (2025-07-18) implemented per-endpoint base URL support.